# Worked example: an afternoon with Claude Code 2.1.281 on macOS

A developer on a Mac updates Claude Code to 2.1.281 and opens a web project that also contains a plugin. Five changes from that release come up.

On launch, the large CLAUDE.md notice appears. No single instruction file in the project is very big, but there are many mid-sized ones and several @-imports. The notice now counts instruction files together, which is why this setup is caught.

The developer asks Claude to start the local dev server, and in the sandbox it can't bind a port. Under the improved macOS sandbox guidance, Claude points to the setting `sandbox.network.allowLocalBinding`.

Next comes the plugin:

```bash
claude plugin validate
```

The command now checks MCP (Model Context Protocol) servers. It reports one `.mcp.json` entry that would be silently dropped at load. Had the plugin held an undeclared `${user_config.*}` reference or an insecure URL, those would have been reported too.

A second directory is not a git repository, but a WorktreeCreate hook provides agent worktrees there. The developer runs `/batch`, and it works, because 2.1.281 lets the command run where such a hook supplies the worktrees and not only inside a git repository.

After answering many permission prompts, the developer runs `/insights`. Its new auto mode recommendation gives an estimate of how many of the permission prompts in recent sessions auto mode could have handled.